**My account's default model is Opus 5.6. Why do my new Claude Code sessions open on Opus 5.5?**

Most likely you have fast mode on. On the Anthropic API, subscription plans included, Opus 5.6 doesn't generally get fast mode (the quicker, more expensive speed setting toggled with `/fast`), so Claude Code substitutes Opus 5.5 where it can. If your account's default model or your saved `opus` alias would put you on Opus 5.6, new terminal, VS Code, and Agent SDK sessions begin on Opus 5.5 and bill at fast mode pricing. That continues until you select Opus 5.6, which then runs at standard speed.

Background sessions are the exception. They don't make the switch to Opus 5.5, so Opus 5.6 runs in them at standard speed.